The pilot row is the record an eval runner writes during its first run in the claude-api skill's build-eval workflow, a run covering the full set if cheap or a handful of inputs if not. It is read before anything is computed, since the printed number alone is not enough. `model`, `usage`, the trace file and whichever guardrail fields the user picked must all be present and non-trivial. A gap here repeats on all N cases and usually cannot be reconstructed after the full run, so the runner is fixed until one row is complete.